`mcp_server_created` is an activity type in the Claude Compliance API activity feed (GET `/v1/compliance/activities`), and its response object is named `McpServerCreated`. It records that an MCP server was added to the organization. Two string fields identify the server: `mcp_server_id` holds the server's tagged ID, and `mcp_server_name` holds its display name.